The nda-review skill in Anthropic's commercial-legal plugin (claude-for-legal repository) has Claude rate every flagged item in a YELLOW NDA triage and every critical issue in a RED one on two separate four-level scales. Legal risk runs 🔴/🟠/🟡/🟢. Business friction has named levels: 🔴 Blocks deals, 🟠 Slows deals, 🟡 Confuses customers and 🟢 Invisible. The template line is:

```markdown
   **Legal risk:** [🔴/🟠/🟡/🟢] | **Business friction:** [🔴 Blocks deals / 🟠 Slows deals / 🟡 Confuses customers / 🟢 Invisible]
```